Nothing fails when a bakery chain's developer runs her terminal commands against Claude, yet she isn't sure they are going through the company's AWS account. She exported a region an hour ago and can't remember setting anything else.

She is using the `ant` CLI, the command-line tool for Claude, and wants Claude Platform on AWS, the Anthropic-operated service with AWS IAM access control and billing. The CLI has no client to construct. Two environment variables decide the routing: once `AWS_REGION` and `ANTHROPIC_AWS_WORKSPACE_ID` are both set, `ant` commands go to Claude Platform on AWS. The exception is `ant beta:worker`, which this routing doesn't cover.

Her doubt is justified, because a missing workspace ID doesn't throw an error, so a clean run proves nothing about the setup. She can confirm it with one command:

```bash
ant auth status
```